An architecture firm's specification-checking agent hands trivial lookups to helpers and gives them one-line instructions. Its developer has already reviewed the delegation lines in the system prompt, skills and agent files, and Claude Fable 5.2 still starts more subagents than the work needs. The subagent tool's description is next.

A new description should cover three things, adapted to the firm's requirements:

- what a subagent adds to the cost of a session
- when delegating is worth it and when it isn't
- how to brief a subagent the model starts

If over-delegation persists, the developer should write more about what a subagent costs in this harness and test the change. At `high` effort in Anthropic's testing, a longer description focused on cost roughly halved the number of subagents relative to a shorter one. The revised tool definition belongs in new conversations only.